`POST /api/v2/rum/analytics/aggregate` aggregates RUM (real user monitoring) events in the Datadog REST API, and its request has the same shape as log aggregation. Two related endpoints sit beside it in the endpoint reference of the `datadog-api` skill from Anthropic's claude-tag-plugins repository: `GET /api/v2/rum/applications` lists RUM applications, and `GET/POST /api/v2/rum/config/metrics` handles custom RUM-based metrics.

```
POST /api/v2/rum/analytics/aggregate
GET /api/v2/rum/applications
GET/POST /api/v2/rum/config/metrics
```